Expiry tracking, compromise response and tunnel removal each have dedicated steps in Claude Enterprise, so an Enterprise customer should follow those. A team building on Claude Platform is in a different position: trying the feature there requires requesting access first, through https://claude.com/form/mcp-tunnels. The release stage of MCP tunnels on Claude Platform is research preview.